An organization on a Claude Enterprise plan may want its Business Associate Agreement (BAA) with Anthropic to reach both the tools on members' computers and several cloud features. On computers, that means Claude Code in the terminal and in Claude Desktop's Code tab, plus Cowork in Claude Desktop, all in local mode. It also means chat, unified Claude (chat and Cowork combined), Claude Code cloud sessions such as Claude Code on the web, cloud scheduled tasks, and Remote Control. The organization setting that groups them is the unified HIPAA configuration. Some features remain outside it, including Cowork in the cloud.